Region availability for Claude Platform on AWS spans all AWS commercial regions. The region you pick fills the `{region}` slot in the base URL, `aws-external-anthropic.{region}.api.aws`. Amazon Bedrock works differently: for both `bedrock-mantle` and `bedrock-runtime`, availability follows the Amazon Bedrock regions list that AWS publishes. Region availability is one of the things that changes in a migration from Bedrock.